**How Claude Code decides whether to replace a plugin's cached copy**

Whether you run `claude plugin update` yourself or background auto-update does the check, Claude Code makes a single comparison. It works out the plugin's version afresh and compares it with the value stored for that install in `installed_plugins.json`. Equal values mean the cached files are not replaced. The value being compared is the computed version, which Claude Code produces for each plugin it installs and also uses as the name of that plugin's directory in the cache.